Pointing to real examples for voice is a prompting technique for content drafting in Claude Cowork. The skill already knows generic marketing register, so the prompt names the place where the brand's published posts live, such as HubSpot. That mention sends Claude to read those posts through the connector, the link the user has added for that tool, and to mirror their sentence length and structure.